# Design note: what the Rust MCP tutorial client trusts and what it checks

The Rust client in the Model Context Protocol (MCP) "Build an MCP client" tutorial launches a server process, holds an Anthropic API key and relays tool output to Claude. Each of these roles has a matching security practice.

**Server commands.** The client starts whatever command it is given, so it should be pointed only at trusted servers and trusted executable commands.

**Credentials.** API keys belong in a `.env` file or in the environment, stored securely.

**Tool output.** A tool may declare an output schema, `outputSchema`, that describes its structured result. Structured results should be validated against that declaration, and the client does so.

Validation sits in the middle of the per-query flow. The client first sends Claude the query together with the server's tool definitions. It then runs each tool that Claude asks for through the MCP session, checking structured results against their schemas. Results go back with Claude's own blocks left unchanged, and failed calls are included with the `is_error` mark. These rounds repeat until Claude replies without calling a tool or the `MAX_TOOL_TURNS` limit is reached, and the gathered text is then shown in the terminal.

A failed check produces one of two errors:

```text
Tool ... declares an output schema but returned no structured content
Structured content from tool ... does not match its output schema
```

In either case the MCP server has returned a result that falls short of its own `outputSchema`.